**Our callback got a `state` we never issued**

*Logs for our Claude connector sign-up show a callback whose `state` isn't in any session. Another one arrived with no `iss` at all. Where do I send these browsers?*

Both go to an error page on your own site. Don't use the `redirect_uri` from Claude's request for either.

The rule, in sign-up from a connector with the signing in with Claude beta, covers two checks at your callback. The first fails when the returned `state` matches neither a saved request from Claude nor a flow that your product started itself. The second fails when the callback's `iss` parameter is missing or has the wrong value.